A team links several cloud accounts and projects in Anthropic's Verification Portal so that it can send user profile IDs, and each one reaches the status **Linked**. One follow-up remains. The team should write down which accounts or projects it linked and pass that list along. For links made to send user profile IDs, the recipient of that information is the team's Anthropic account team.